**Which tab a browser action runs on**

The active tab is where actions like `get_page_text`, `scroll_to` and `scroll` run by default in the browser toolset of the Claude platform's beta Messages API. Directing one of these actions at a particular tab takes one more field in its input, the optional `tab_id`. The `scroll` input below leaves it out and so acts on the active tab:

```json
{"scroll_direction": "down", "target": {"type": "coordinate", "x": 100, "y": 200}}
```